**The Plugins API as a source of IDs for Claude Tag Bundles**

The Plugins API returns your organization's plugin IDs as a paginated list, so expect to page through the results. Those IDs go in a Bundle's `plugin_ids` field in the Claude Tag API (beta, Claude Enterprise organizations only). Four SDKs spell the field differently: Java uses `pluginIds`, C# `PluginIds`, PHP `pluginIDs` and Go `PluginIDs`. Organizations with HIPAA readiness enabled don't have access to the Plugins API.